No started phase is left open at the end of a dynamic workflow run in Claude Managed Agents (beta). The platform promises an end for each one, and a phase that remains open as the run finishes is closed ahead of the run's final status event. A client watching the stream of an archived session won't see either event delivered, and should list the session's events to find them. The two events, in their promised order, are `workflow_run.phase_ended` and then `workflow_run.status_ended`.